Amazon Bedrock handles the `computer_20251124` computer tool differently from model to model. For Claude Sonnet 5.5, Bedrock still accepts it, even though that model rejects the tool with a 400 on the Claude API and Google Cloud. For Claude Opus 5.6 and Claude Sonnet 5.6, Bedrock returns a 400. In every case where the earlier tool is refused, the `tools` entry to declare is this one:

```json
{"type": "computer_toolset_20260801"}
```